A greenhouse-monitoring product has an agent that reviews sensor readings every hour. Run after run fails before a session appears, yet the job still looks active, so an alert that watches only for pauses never fired.

The failed records show `session_creation_rejected_error`. In Claude Managed Agents (beta, header `managed-agents-2026-04-01`), a scheduled deployment starts sessions on a cron schedule, and its setting `async_tools: {type: "enabled"}` gives each run's session async tools, which change how a client answers tool calls. A run that can't have async tools fails with `session_creation_rejected_error`, and the deployment does not pause.

When runs keep failing this way, update the deployment with this field:

```json
"async_tools": {"type": "disabled"}
```

The alert should also look at failed runs, which are listed by `GET /v1/deployment_runs?deployment_id=...&has_error=true`, because the deployment's pause state does not reveal this failure.